**Taking away sandbox read access to a Windows profile in srt**

Undoing the read access that Anthropic Sandbox Runtime (alpha on Windows) gave its sandbox group to a user's profile restores each recorded path's access list and deletes empty directories the grant made. It needs all sandbox sessions and commands closed; otherwise the attempt changes nothing and reports `kept_grants_in_use` with the process named. The current record can be viewed with `srt-win profile status`. Removal is done by `windows-uninstall`, by `forgetWindowsProfileRead({ srtWin })` or its non-blocking form `forgetWindowsProfileReadAsync()`, or by this command:

```
srt-win profile forget
```